A session in Claude Managed Agents (beta) can emit an authentication or downstream error and keep running, even though the credential involved was accepted earlier without complaint. A successful create call says nothing about whether a secret is valid, because no check happens at that point and a bad value first shows itself when the session runs. This store-as-provided behavior applies to vault credentials, the per-user secrets a session references by vault ID.